The wording on screen doesn't match anything in a surveying company's internal wiki. An Owner tries to connect a drone-imagery index to Claude, and claude.ai answers: **This organization already has the maximum number of tunnels it may create**. The wiki covers only **Limit of 10 tunnels reached**.

Both messages concern MCP tunnels in Claude Enterprise, and they share one fix with two options. The Owner can remove a tunnel that the company doesn't use, or ask the Anthropic account team about the limit.

Removal deserves a conversation first. Removing a tunnel archives it, and an archived tunnel can't be brought back. The Owner should choose and remove the tunnel together with the person who runs its tunnel stack. Tunnels are listed under **Organization settings > Tunnels** in claude.ai.